# Admin's logbook: the day the EFS terms got accepted

*Kept by an Organization Admin on Claude Models on Google Cloud (Anthropic managed), while getting access to Enterprise Frontier Safeguards (EFS), which is in beta.*

**First entry.** I opened the Programs page of the Claude Console (platform.claude.com/settings/programs) and looked for **Accept terms** on the **Enterprise Frontier Safeguards** card. The button wasn't there, so I took the fallback on the same page and clicked **Open Verification Portal**.

**Second entry.** In the portal, the EFS card read **View**. That label means our company has already applied. Had it read **Apply**, the application would still be ahead of us.

**Third entry.** The application's page showed **Finish setup**, and clicking it brought me to the terms. Without that button, we would have been left waiting for the decision. The portal had me confirm the program requirements, which it can ask for before acceptance, and then I clicked **Accept terms**.

**Fourth entry.** Acceptance is only half of access. Anthropic also needs a record that our organization doesn't process protected health information (PHI), and that record rules out HIPAA readiness for the organization. When the portal asks about PHI, its prompts are the route. It didn't ask me, so I requested that our Anthropic account team add the record.

**Note for whoever repeats this elsewhere.** A company that has both a Business Associate Agreement (BAA) with Anthropic and Legacy Zero Data Retention (ZDR) must not confirm that its current organization is free of PHI, whether in the portal or through the account team. It uses EFS in a new organization. If the portal won't open, or access is missing and none of these cases explains it, ask the account team or Anthropic support.